At a veterinary clinic, a receptionist confirms an appointment slot for the scheduling agent's helper, and an error appears at once. The developer had only handled failures in the main conversation, and only in the middle of work.

The scheduler is built on Claude Managed Agents (beta, header `managed-agents-2026-04-01`) with async tools, where scripts make the tool calls and can wait for an answer. An `exhausted` error is a `session.error` event whose `retry_status` has type `exhausted`. The kind that comes from outside a model request can arrive while the server is starting to run a thread again. This applies to any thread, not just the primary one, and it can happen right after an answer or a message is sent. The app should keep watching each thread's events after submitting input, then read the idle event, which has `requires_action` or `retries_exhausted`.